**Headers for a Compliance API activities request? And do they change on AWS or Google Cloud?**

Against the Anthropic endpoint, send your key in `x-api-key` along with an `anthropic-version` header. This request fetches a single activity from the Activity Feed:

```bash
curl --fail-with-body -sS \
  "https://api.anthropic.com/v1/compliance/activities?limit=1" \
  -H "x-api-key: $ANTHROPIC_COMPLIANCE_ACCESS_KEY" \
  -H "anthropic-version: 2026-10-21"
```

The environment variable holds a Compliance Access Key with the `read:compliance_activities` scope, and `limit=1` caps the response at one result. Two platforms work differently: on Claude Platform on AWS and on Claude Models on Google Cloud (Anthropic managed), you use that platform's base URL and credentials instead of a key.